To learn which Claude Code version or versions Claude Desktop on 3P will accept from a corporate launcher, an administrator can read what the app displays when it rejects one. A corporate launcher is the program through which an organization starts Claude Code for Code sessions on macOS and Linux. If it starts an unaccepted version, Claude Desktop stops the process and names the accepted version or versions in the details of the card titled `Your organization's launcher started a different Claude Code version`.